An instructor running an evening programming course needs a small demonstration of searching by meaning, one that fits on a single slide.

The motivating example in the Claude Cookbooks embeddings guide suits this. Its corpus has six documents, covering the Mediterranean diet, photosynthesis, 20th-century innovations, rivers, Apple's conference call and Shakespeare. Each is converted into an embedding, a vector of numbers, with Voyage AI's `voyage-2`. The query gets the same treatment:

```python
query = "When is Apple's conference call scheduled?"
```

A nearest neighbor search then finds the document closest to the query in the embedding space, since smaller distances predict higher relatedness. The output is the 5th document, which states that Apple's call to discuss fourth fiscal quarter results and business updates is scheduled for Thursday, November 2, 2023 at 2:00 p.m. PT / 5:00 p.m. ET. That is the document that answers the question.